**Edit types `clear_tool_uses_20250919` and `compact_20260112`**

`clear_tool_uses_20250919` is the edit type for tool-result clearing in the Claude API's `context_management` parameter. It removes old, re-fetchable tool results and keeps the record that each call happened. `compact_20260112` is the edit type for compaction, which distills the context window into a summary so the agent can continue. Each string goes in the `"type"` field of an entry in `"edits"`, as in this Python fragment:

```python
{"type": "compact_20260112", "trigger": {"type": "input_tokens", "value": 180_000}}
```

The Claude Cookbook example that used both passed the betas `context-management-2025-06-27` and `compact-2026-01-12`; its 180,000 trigger was a demo value.